An engineer at a video-subtitling service changed the address where Anthropic sends alerts about the company's storage buckets. She wonders whether that edit also re-encrypted the secret her receiver uses to check signatures.

It didn't. Her alerts come from organization webhooks, a Claude API beta that uses the `webhooks-2026-10-07` header. Her default workspace, where Anthropic stores the endpoints, uses a customer-managed encryption key, and different requests apply that key to different values:

| Value | Encrypted with the key when you |
| --- | --- |
| `name` and `description` | Create the endpoint, or send any update |
| Signing secret | Create the endpoint, or replace the secret |

Her `url` change was an update, sent as `POST /v1/organizations/webhooks/{webhook_endpoint_id}`, so it encrypted `name` and `description` even though she left them alone. An update doesn't encrypt the signing secret. For an existing endpoint, that takes `POST /v1/organizations/webhooks/{webhook_endpoint_id}/regenerate_signing_secret`.